Appending `tool_use` / `tool_result` pairs is one of two ways to handle an untrusted file already in a running Claude conversation. The opening message and `system` are kept as last sent, and each new version of the file arrives as a pair. Thinking produced since those parts last changed survives. The cost is that the old text remains where Claude reads it as an instruction. If they changed earlier in the conversation, also send `prefix_mismatch_behavior: "drop_block"`, which requires `adaptive` thinking.